**Creating my first Managed Agents environment. What are sensible picks for the sandbox type and the network setting?**

Choose a cloud sandbox and set the environment's `networking.type` to `limited`, naming only the hosts the agent needs. Those are Anthropic's recommendations for Claude Managed Agents, which is in beta.

The exception for the sandbox is narrow: use a self-hosted one when the agent's tools must run on infrastructure you control. You then secure that sandbox yourself, and you set equivalent traffic limits in your own firewall, because the environment network limits apply to cloud environments.

For a cloud environment, put the permitted hosts in `allowed_hosts` (the Java and PHP name is `allowedHosts`, the C# and Go name `AllowedHosts`). Set networking in every create request, since a request that omits it might get `unrestricted`.